**Unverified claims about request origin in Inference hooks**

An app can report on its own identity, and Anthropic does not check that report before an Inference hooks request reaches your AI security server (the verdict service used by Claude Enterprise organizations). A rule such as "skip inspection whenever the request says it came from a code editor extension" would therefore hinge on unverified data. Origin information serves for routing, and a security-critical verdict needs more behind it. The two fields affected are `source.client`, for the kind of app, and `source.application`, for the Claude product.